**I always thought tool descriptions were only hints for the model. Do they affect permissions too?**

Under one policy they do. When a custom tool in Claude Managed Agents (beta) has the `auto` permission policy, the server determines whether to allow each call, deny it or ask you, and it relies on the tool's name and description. The description should therefore say what the tool changes.

A tool named `add_ticket_note` shows the style:

```python
"name": "add_ticket_note",
"description": "Add an internal note to one support ticket and return the note ID.",
"permission_policy": {"type": "auto"},
```

That one sentence names the action, the thing modified (a single ticket) and the return value. Before enabling `auto`, confirm that your application checks each call's outcome, because it is the one that runs custom tools.